Route-setting plans for a climbing gym take a while to generate, and the owner keeps asking the developer two things about a particular job: what state it is in and how much it has consumed. So far he has guessed from timestamps in his own logs.

One call answers both questions. In Managed Agents on Claude Platform, each job is a session, a run of an agent with an ID prefixed `sesn_`. In the TypeScript SDK, the object returned by `await client.beta.sessions.retrieve(id)` (beta namespace) exposes `status` and `usage`.

```typescript
import Anthropic from "@anthropic-ai/sdk";

const client = new Anthropic();

const session = await client.beta.sessions.retrieve("sesn_011CZxAbc123Def456");
console.log(session.status, session.usage);
```

The session ID is the only argument, so storing `session.id` when the job is created is enough for later checks. One value that `status` can hold is `"terminated"`.